A developer who needs Zoom Phone call recordings can pick an endpoint based on the identifier already in hand. With a call ID, the request is `GET /phone/call_logs/{id}/recordings`, whose operation ID is `getPhoneRecordingsByCallIdOrCallLogId`. With a user ID, `GET /phone/users/{userId}/recordings` returns that user's recordings under the name `phoneUserRecordings`. With neither, `GET /phone/recordings` gets call recordings as `getPhoneRecordings`. All three appear in the Recordings table of the Phone reference file (`skills/rest-api/references/phone.md`) in the partner-built Zoom plugin, in the anthropics/knowledge-work-plugins repository.